Prompt caching in the Claude API stores and reuses prompt context, which shortens input processing. It has no effect on how long Claude takes to generate a response. The Claude Cookbook tutorial of August 14, 2024, which ran a multi-turn conversation on `claude-sonnet-4-5`, attributed most of the latency left after the initial cache setup to the generation of the output.